Suppose an organization requires Bash sandboxing in Claude Code, meaning operating-system limits on where shell commands write and which servers they contact. An administrator might expect those limits to also hold when Claude uses its file tools or its web tools. They don't: both kinds of tool run beyond the sandboxing policy's limits on files, hosts, and credentials. To restrict them, the administrator turns to a different mechanism and adds permission rules. A `Read` deny rule is one example of such a rule.